**Claude Code native install on Windows**

The native install of Claude Code has two commands on Windows, one for each shell. In PowerShell:

```powershell
irm https://claude.ai/install.ps1 | iex
```

In CMD:

```batch
curl -fsSL https://claude.ai/install.cmd -o install.cmd && install.cmd && del install.cmd
```

The prompt identifies which shell is open. PowerShell shows `PS C:\`, while CMD shows `C:\` without the `PS`. Run the command that matches the shell shown in the prompt.